**Browser `tool_use` blocks in the Claude beta Messages API**

A browser `tool_use` block is how each call to the browser toolset shows up in the Claude beta Messages API. It has `type: "tool_use"`, an `id` string, a `name` that identifies the action (for example `"scroll"` or `"key"`), and `toolset_name: "browser"`. The shape of `input` depends on the action. An optional `caller`, of type `BetaToolUseCaller`, records which party invoked the call: the model directly, or a server tool on its behalf.

```json
{
  "type": "tool_use",
  "id": "call_1",
  "name": "wait",
  "toolset_name": "browser",
  "input": { "duration": 2 }
}
```